# Customer quote and internal cost-basis sheet compared

For each job, the quote-build skill in Anthropic's Claude for Manufacturing plugin has Claude assemble two documents with different readers.

| | Customer-facing quote | Internal cost-basis sheet |
|---|---|---|
| Reader | The customer | The estimator and the estimator's manager |
| Contents | Line items, prices, quantity breaks, lead time, validity period, terms, and the assumptions and exclusions list | Full cost buildup with every source cited, comparables used and how they differ, margin applied, every assumption made |
| Margin line | Never | Shown |
| Figures block | Never | Included |

The quote is a controlled document. It uses the plant's own template, captured when the `onboarding` skill ran, and never the plugin's house style. Its terms cover payment, freight, packaging and liability, given as the customer stated them or as the plant's standard where the customer stated nothing.

That substitution is never silent. The assumptions and exclusions list names each commercial term quoted against the plant's standard, and it flags any stated term that clashed with the plant's own. According to the skill, this list "is what protects the plant when the customer's expectations diverge later."

The internal sheet serves a different purpose: the estimator can hand it to a manager and defend the price without re-deriving it. Its figures block records every count of orders, lines and comparables (prior jobs used as reference points) and every extended figure, each with the filter or arithmetic behind it.

Rates follow the same division by audience. They are resolved per `shared/secret-config.md` and appear only where the audience rule allows. Nothing is written back to the ERP, since the quote is something the estimator files and sends.